**If I set `git.repository_skills` to `false`, are a repo's skills hidden from the agent?**

We run self-hosted Claude Managed Agents and want to attach a repository with many contributors. I believed this setting fully shut off whatever is in `.claude/skills`.

**Answer:** It doesn't hide them. Setting `git.repository_skills` to `false` only stops your server from pointing agents to a repository's skills. Agents can always read them. Skills in a repository's `.claude/skills` directory are a way to instruct the agent, so anyone who can commit to that repository can instruct the agent through them. With many contributors, check who has commit access before you attach the repository to a session.